**Q: My tech lead asked three things about prompt caching on the Claude API: how long entries last, what breaks them, and what we save. Can one page answer all that?**

Yes. The prompt caching page, `https://platform.claude.com/docs/en/build-with-claude/prompt-caching.md`, covers cache durations, what invalidates the cache, and the pricing benefits. It also handles the follow-up questions your lead is likely to raise. Pre-warming is described there, including what pre-warming rejects, so check those rejections before planning around it. Concurrent-request timing is covered too, which is relevant if you send requests in parallel. For the build itself, the page shows `cache_control` usage and implementation examples.